Unified Claude is on by default in current versions of Claude Desktop. That default holds even on devices whose deployed MDM profile sets any of these configuration keys to `false`:

- `chatTabEnabled`
- `chatAdvancedFileAnalysisEnabled`
- `coworkTabEnabled`

An administrator who pushes a profile with one or more of these keys set to `false` should therefore expect Unified Claude to still be on across the devices that run a current version of the app.